**Questions about the later modules of "Claude with Amazon Bedrock"**

*Does this Claude Academy course include Claude Code?*
Yes. The Agents module has lessons on Claude Code in action, enhancements with MCP servers and parallelizing Claude Code. Automated debugging is in the same module.

*Is Computer Use taught?*
Agents devotes two lessons to it, one called "Computer Use" and one called "How Computer Use works". The module's last lesson is on the qualities of agents.

*Where is MCP itself explained?*
MCP stands for Model Context Protocol, and the course gives it a module directly before Agents. On the client side, the lessons are about MCP clients, implementing a client and prompts in the client. The other lessons cover project setup, the server inspector, defining tools with MCP, defining prompts, and defining and accessing resources.

*How far into the course are these two modules?*
They are the seventh and eighth modules after the introduction, which gives an overview of Claude models. Ahead of them are Working with the API, Prompt evaluations, Prompt engineering, Tool use, Retrieval Augmented Generation and Features of Claude. The course is on academy.claude.com.

*How is learning checked?*
There are eight quizzes. Agents has no quiz of its own and is followed by the final assessment quiz, which is the last of the eight. A completion badge is part of the course as well.